**Why client-level `extraHeaders` won't keep `X-Api-Key` in PHP**

An `X-Api-Key` header placed in the client's `extraHeaders` would be lost on some calls in the Anthropic PHP SDK. Requests that carry their own `extraHeaders` replace the client's set, and that describes each `$client->beta` endpoint needing a beta header. For a gateway that reads `X-Api-Key`, the PHP release for Claude API version `2026-10-21` needs a different tool to undo its bearer-token default: a middleware that strips `Authorization` and adds the header.

```php
use Anthropic\Client;
use Psr\Http\Message\RequestInterface;
use Psr\Http\Message\ResponseInterface;

$sendXApiKey = fn (RequestInterface $request, callable $next): ResponseInterface => $next(
    $request->withoutHeader('Authorization')->withHeader('X-Api-Key', $apiKey)
);

$client = new Client(apiKey: $apiKey, requestOptions: ['middleware' => [$sendXApiKey]]);
```